"Will rulebook questions still work if we change models?" asks the developer of a board game companion app. Players upload a game's rules as a PDF and ask how a turn plays out. The prototype runs on `claude-opus-5-6`, and the team wants to try `claude-sonnet-5-6` and `claude-haiku-5-5` as well, without building on something experimental.

On Claude Platform, the feature doing this work is PDF support, which lets Claude answer questions about the text, pictures, charts and tables in a PDF. Its status is stable, and all active Claude models support PDF processing. The three models the team is comparing are all among the supported ones, alongside others such as `claude-fable-5-2`, `claude-opus-4-8` and `claude-haiku-4-5-20251001`.

For the comparison, the developer keeps sending the rulebook in a `document` content block through the Messages API and sets the `model` parameter to each candidate in turn.